A developer builds a dependency-audit agent for a mobile app on Claude Managed Agents (beta). Runs finish with a terse verdict, and to understand how the agent got there she scrolls through every tool call by hand.

One debugging technique is to add logging instructions to the agent's system prompt, asking it to summarize what it did and what it found. The wording is hers to choose, for example:

```text
When you finish, summarize the steps you took and what you found.
```

The summary gives her a short account to start from when a result looks wrong. It sits alongside other debugging checks: `session.error` events, through which a session reports errors, and the **Tools** tab of the Inspector in the Claude Console's session viewer, which shows each tool's failures.